Someone who keeps documents in an Everlaw database and wants to search or explore them from within Claude can find an integration for that job on claude.com. The Claude marketplace lists it under the name Everlaw. Searching and exploring the user's own Everlaw database in Claude is the function that the marketplace entry states for it.